**Token counting with async tools**

Token counting supports async tools on the Claude API and follows the same rules as a Messages request. Async tools let your application answer a slow call with `status: "running"` and send the outcome later. A count for such a request includes three async items: the wait tool, the short text that the API adds to running results and late results, and any call that Claude still receives after a compaction summary.